**We have skills from plugins, from our repo, and from people's personal settings. When one of them runs a shell command as it loads, can my hook tell which skill it was and where it came from?**

Yes. In Claude Code v2.1.332 or later, a `PreSkillShellCommand` hook runs before each such load-time command (an injected command) and receives two fields for this purpose.

`command_name` is the name of the skill or command that is loading, such as `pr-summary`. A plugin's skill carries the plugin's name too, as in `my-plugin:deploy`.

`command_source` tells you the origin, with values such as `userSettings`, `projectSettings`, `policySettings`, `plugin`, or `builtin`. Your script could, for example, log every command but apply a stricter check when `command_source` is `plugin`.